Raw angle brackets are showing up in Aisha's interface. She is a React developer on a menu-design tool for restaurants, her server sends her an HTML snippet for each style that Claude proposes, and React prints the snippet as text.

Anthropic's AskUserQuestion HTML previews demo for the Claude Agent SDK deals with the same data. There, the `AskUserQuestion` tool, which Claude uses for clarifying questions, supplies an HTML fragment in each option's `preview` field when `previewFormat: "html"` is set. The TypeScript React 18 client shows every option as a card. Its `QuestionView` component inserts `opt.preview` through React's `dangerouslySetInnerHTML` and sanitizes the HTML with DOMPurify.

Aisha should copy both halves. The SDK already removes `<script>` and `<style>` tags, and the demo still runs DOMPurify on the fragment. Options that have no preview appear with just a label and description.